The Claude for Financial Advisors disclosure places responsibility on the plugin's users. They remain solely responsible for all investment decisions, client communications, supervisory review, recordkeeping, and compliance with applicable laws, regulations and firm policies. Anthropic, for its part, does not monitor, supervise or assess the suitability, legality, appropriateness or compliance of actions taken based on the plugin's outputs.